100% of video drawing is handled inside the Zoom Meeting SDK for Windows, even when the meeting window belongs to the app. A developer therefore writes no `BitBlt` calls, makes no GDI calls and handles no `WM_PAINT` for the video. This division of work, in which the app does zero rendering, is one of the key architectural facts that the Zoom plugin for Claude gives for Custom UI mode.